# A conversation about hardening a CMEK key policy on Claude Platform on AWS

Two engineers are reading Anthropic's sample AWS KMS key policy for a customer-managed encryption key (CMEK).

**Priya:** What does Anthropic's side get to do with our key?

**Tomás:** The service principal `aws-external-anthropic.amazonaws.com` gets `kms:Encrypt`, `kms:Decrypt` and `kms:GenerateDataKey` from `AllowClaudePlatformOnAWSCrypto`, plus `kms:DescribeKey` from `AllowClaudePlatformOnAWSDescribe`. Both statements use `"Resource": "*"`. We copy that principal name as Anthropic publishes it, never from an email or chat message.

**Priya:** Is that principal ours alone?

**Tomás:** No, all organizations on Claude Platform on AWS share it. This entry, which must stay in both statements, holds it to workspaces in our AWS account:

```json
"ArnLike": {
  "aws:SourceArn": "arn:aws:aws-external-anthropic:*:<AWS_ACCOUNT_ID>:workspace/*"
}
```

**Priya:** I'd add `aws:SourceAccount` as a second check.

**Tomás:** Leave it out. When Anthropic calls the key, the source ARN is the only one of the two that it sends. IP-based restrictions stay out as well.

**Priya:** At least the compartment ID list narrows everything to the workspaces we name.

**Tomás:** Only encryption and decryption. That list sits in a `StringEquals` entry in the crypto statement, and the describe statement carries `ArnLike` alone, so the list has no effect on `kms:DescribeKey`.

**Priya:** How would we narrow that call?

**Tomás:** In both statements we swap the `aws:SourceArn` value for a JSON array of full workspace ARNs, in the form `arn:aws:aws-external-anthropic:<REGION>:<AWS_ACCOUNT_ID>:workspace/<WORKSPACE_ID>`. The array has to cover each workspace the key is already attached to. With that in place, `StringEquals` becomes optional.